**How many runs sit behind Anthropic's bug-hunting numbers for huge codebases? One lucky attempt per model wouldn't convince me.**

Each configuration got ten runs, 170 in total. Anthropic's internal defect-search benchmark ran on Claude Managed Agents in three batches: 51 runs on October 27 to 29, 2026, 69 on November 2 to 3, and 50 on November 3 to 4. That last batch was Claude Fable 5.2's, and it ran before the model's release. In each run, the job was to find 130 defects planted in about 22 million tokens of code from 14 public Python packages, divided into 201 parts because the work is larger than one context window. Grading was deterministic.